A platform administrator, Wen, is preparing a workspace for a new team. Before any testing begins, he wants to see which setup and connection operations Claude would be given.

The MCPJam connector in the Claude marketplace lists these tools named for projects, servers and clients:

```
create_project
create_project_server
connect_project_server
cancel_project_server_connection
call_server_tool
check_host_compatibility
create_client
```

Four names mention projects: `create_project`, `create_project_server`, `connect_project_server` and `cancel_project_server_connection`. The remaining three are `call_server_tool`, `check_host_compatibility` and `create_client`. One limit matters for Wen's review: the connector, which links Claude to MCPJam projects for testing MCP servers, accesses hosted project resources and does not launch local stdio servers on a user's computer. An MCPJam account and project access are required.